**Putting category meanings into a Claude moderation prompt in Python**

To show Claude what each prohibited category means, store the policy as a dictionary instead of a plain collection of names, then render each pair as `category: definition` on its own line:

```python
unsafe_category_definitions = {
    "Privacy": "Content that contains sensitive, personal information about private individuals.",
    "Self-Harm": "Content that enables, encourages, or excuses acts of intentional self-harm.",
}

unsafe_category_str = "\n".join(
    f"{category}: {definition}"
    for category, definition in unsafe_category_definitions.items()
)
```

Inserting `unsafe_category_str` into a Claude API prompt delivers labels and their meanings together. The dictionary takes the place of the names-only `unsafe_categories` input, and Anthropic's function built on this swap is `moderate_message_with_definitions`.